**We run services in several languages against Claude on Google's Agent Platform. What is the SDK client called in each?**

You are describing Claude Models on Google Cloud (Google managed), and its client in the Anthropic SDK is `AnthropicVertex`. Five SDKs use a different form of the name:

| Language | Client |
| --- | --- |
| C# | `AnthropicVertexClient` |
| Go | `vertex.WithGoogleAuth()` |
| Java | `VertexBackend` |
| PHP | `Anthropic\Vertex\Client` |
| Ruby | `Anthropic::VertexClient` |

The common thread is the word `Vertex`, present in every SDK's client name and lowercase in Go. If one of your services has a client name containing `GoogleCloud`, that service is calling Claude Models on Google Cloud (Anthropic managed).